Claude Tag is Anthropic's way of bringing Claude into Slack as a teammate, announced in beta on June 23, 2026 for Team and Enterprise customers. According to Anthropic, Claude in Claude Tag remembers relevant context from the Slack channels it is in. It can also plan tasks for later. The channels in question are the ones a team has chosen to give Claude access to.